Defining tools, resources and prompts with MCP is taught in Claude Academy's course "Claude with Google Cloud's Vertex AI," along with the client side of the work: what MCP clients are, implementing a client, accessing resources and using prompts in the client. One lesson is devoted to the server inspector. The module takes its title from the full name of MCP, "Model Context Protocol."